**The `[LINE_NOT_RUN]` code in Claude Desktop**

`[LINE_NOT_RUN]` is a bracketed code in Claude Desktop's remote setup failure messages, which appear when the SSH login worked but Claude Code couldn't be copied to the remote machine or started there. Begin with the checks that the message itself names. The cause may be a `ForceCommand` wrapper, a command filter or a session recorder that refuses Desktop's commands before your shell runs them. In that case, ask the machine's administrator to let your account's commands through unfiltered.